Helen and a colleague share the bookkeeping for a bike shop. She wonders what would stop them both from posting the same month, and, out of curiosity, whether the service in the middle keeps a copy of the shop's sales.

The marketplace listing for the Numbers Game – Square plugin speaks to both points. According to it, Numbers Game does not store Square customers, orders or payments. Those are read when the user asks and then passed to Claude. What Numbers Game says it keeps is limited to two things: the firm's setup and a record of what was booked. The stated purpose of that record is "so nothing is booked twice." By the listing's account, then, the record of earlier bookings is what guards Helen and her colleague against a duplicate entry.